**Aggressive posture (ip-legal cease-desist skill)**

Aggressive is one of three enforcement postures recognized by the cease-desist skill in Anthropic's claude-for-legal ip-legal plugin, alongside measured and conservative. When it applies, the skill directs Claude to draft a firm cease-and-desist letter with a short deadline, often 7–14 days. The consequence language is explicit and names litigation, statutory damages, fees and injunctive relief. The letter includes no settlement softening. Like every output of the plugin, the result is a draft for attorney review.